# Code review: the two-call flow for Claude's Wolfram Alpha tool

This Python function condenses the Claude Cookbook recipe on the Wolfram Alpha LLM API tool (April 3, 2024). It assumes `tools`, the list that defines the `wolfram_alpha` tool, and `process_tool_call`, the function that runs it.

```python
import json
import urllib.parse
import requests
from anthropic import Anthropic

client = Anthropic()
MODEL_NAME = "claude-haiku-5-5"

def chat_with_claude(user_message):
    prompt = f"""Here is a question: {user_message}. Please use the Wolfram Alpha tool to answer it. Do not reflect on the quality of the returned search results in your response."""
    message = client.messages.create(
        model=MODEL_NAME,
        max_tokens=4096,
        tools=tools,
        messages=[{"role": "user", "content": prompt}],
    )
    if message.stop_reason == "tool_use":
        tool_use = next(block for block in message.content if block.type == "tool_use")
        tool_result = process_tool_call(tool_use.name, tool_use.input)
        response = client.messages.create(
            model=MODEL_NAME,
            max_tokens=2000,
            tools=tools,
            messages=[
                {"role": "user", "content": prompt},
                {"role": "assistant", "content": message.content},
                {
                    "role": "user",
                    "content": [
                        {
                            "type": "tool_result",
                            "tool_use_id": tool_use.id,
                            "content": str(tool_result),
                        }
                    ],
                },
            ],
        )
    else:
        response = message
    final_response = None
    for block in response.content:
        if block.type == "text":
            final_response = block.text
            break
    return final_response
```

**Setup.** The imports cover the whole recipe, and one `Anthropic()` client makes both calls to `claude-haiku-5-5`.

**First call.** The prompt wraps the question, asks for the Wolfram Alpha tool, and tells Claude not to reflect on the quality of the results. It allows 4096 output tokens.

**Detection.** A `stop_reason` of `"tool_use"` signals a tool call. The code finds the block by its type, not its position, and then uses its `name`, `input` and `id`.

**Second call.** The same `tools` list is sent again, with `max_tokens=2000`. The history repeats the prompt and Claude's first content, and the result travels in a user message whose `tool_use_id` matches the call.

**Other stop reasons.** The `else` branch keeps the first message as the response. In both branches the answer is the text of the first `"text"` block.